**How to handle every result of the `Agent` tool in TypeScript**

The `Agent` tool in the TypeScript Agent SDK runs a subagent. Its earlier name, `Task`, still works as an alias when the tool is available to the session. The result type, `AgentOutput`, is a union discriminated on `status`, so check that field before reading anything else.

```typescript
import type { AgentOutput } from "@anthropic-ai/claude-agent-sdk/sdk-tools";

function describe(out: AgentOutput): string {
  switch (out.status) {
    case "completed":
      return out.content.map((block) => block.text).join("\n");
    case "async_launched":
      return `Background agent ${out.agentId}: ${out.outputFile}`;
    case "remote_launched":
      return `Cloud task ${out.taskId}: ${out.sessionUrl}`;
  }
}
```

1. **Handle `"completed"` for finished tasks.** You can rely on `agentId`, `content`, `prompt`, `totalToolUseCount`, `totalDurationMs`, `totalTokens` and `usage`. The `content` array holds text blocks, each with optional `citations`. Treat `agentType`, `resolvedModel`, `modelsUsed`, `toolsUsed`, `toolStats`, `worktreePath` and `worktreeBranch` as possibly missing.
2. **Handle `"async_launched"` for background tasks.** This variant always has `agentId`, `description`, `prompt` and `outputFile`. It may add `isAsync`, `resolvedModel`, `modelsUsed` and `canReadOutputFile`.
3. **Handle `"remote_launched"` for cloud work.** Claude Code returns it when it dispatched the task to a cloud session. The fields are `taskId`, `sessionUrl`, `description`, `prompt` and `outputFile`. Use `sessionUrl` as the link to the session and `taskId` as its identifier.

Only the first variant has `content` and `usage`, and the remote variant has `taskId` where the other two have `agentId`.